Only one route in a tabletop-campaign generator started returning `400` errors after Wei added code that stamps the publisher's identifier onto every Amazon Bedrock request. The failing route is the one still pinned to Claude Opus 4.1.

The identifier is a user profile ID, which Claude Platform uses to attribute a request to an end customer. On Amazon Bedrock, every model accepts it except Claude Opus 4.1, where a request carrying the ID can fail with a `400`.

Wei's fix is to make the stamp conditional: include `user_profile_id` in the request body for other models and omit it whenever the model is Claude Opus 4.1. The same omission applies to batch inference jobs. The trade-off is that those Claude Opus 4.1 requests are no longer attributed to any end customer, since a request without the ID never is.